`aud` and `appid` are the two claims to read carefully when writing a Claude API federation rule for v1.0 Microsoft Entra tokens. `aud` contains the identifier URI that was passed as `resource`, for example `api://<APP_ID>`, not the app registration's client ID. Copy its exact value from a decoded token:

```json
"audience": "api://<APP_ID>"
```

`appid` contains the calling identity's client ID. No token has both `appid` and `azp`, so a Workload Identity Federation rule matching `azp` never passes against a v1.0 token.